**Who can open a web page directly**

Ravi is a graduate student collecting changelogs for a survey of open-source libraries. In his Claude Code session, the main conversation has no `WebFetch` tool, and he concludes that a custom research helper couldn't fetch pages either.

In his session, Claude reads web pages through the built-in `web-fetch` subagent. In such a session the main conversation has no `WebFetch` tool of its own, and neither do forks or teammates in agent teams.

Other subagents are different. A subagent that Claude starts with the Agent tool can still call `WebFetch` itself. `WebFetch` is also among the built-in tools that a background subagent keeps, so running in the background, which is the default, doesn't take it away. Ravi defines his research helper as an ordinary custom subagent, and it can fetch the changelog pages with `WebFetch` directly.